**Acceptance checklist for a Compliance API ZIP of an Artifact version**

Apply these checks to an archive of a version's files returned by the Compliance API's Download Code Artifact Content endpoint with `multi_file_format=zip`. ZIPs of Claude Docs and Claude Sheets have no index and are outside this list.

- **The archive opens.** One that cannot be opened is incomplete.
- **The layout is right.** There is a single top-level folder named for the Artifact. The included files sit under `files/` inside it. An archive that holds no file has no `files/` folder.
- **The index exists.** `files.json` is written last, so its absence from the top-level folder marks the archive as incomplete.
- **The index fields parse, nulls included.** `artifact_id` is the ID from the request. `version_id` is null. `title` holds the version's title, falling back to the version's ID when no title is kept. `created_at` is when the version was published, in RFC 3339 UTC, or null if unknown. `files` and `omitted_files` are the lists of included and excluded files.
- **Storage covers the ceilings.** The two lists together name at most 21,000 files. No listed file is over 32 MiB. The `size_bytes` values in `files` sum to at most 1 GiB.
- **The data file is whole.** For a Claude Data dashboard (`claude_dashboards`) or Claude Motion film (`claude_motion`), read `files/_data.jsonl`, which has one JSON object per line, each with a `type`. A `record` line carries `collection`, `key` and `data`, and the final `end` line carries `whole`. A file named `files/_data.partial.jsonl` with `whole` set to `false` means records may be missing.